# Worked example: giving Claude Code more time on a slow, busy setup

A team's Claude Code v2.1.300 sessions hit `529` overloaded errors when the API is at capacity, and their large plugin marketplace times out while refreshing. They also export OpenTelemetry spans. Every variable below is in milliseconds.

**Retry backoff.** The delay between retries of a `529` starts at 500 and tops out at 32000. The team raises the start to 4000 with `CLAUDE_CODE_OVERLOADED_RETRY_BASE_DELAY_MS` (range 500 to 32000, v2.1.292 or later), which spreads retries over a longer window. For later retries to keep spreading apart, they raise `CLAUDE_CODE_OVERLOADED_RETRY_MAX_DELAY_MS` (range 32000 to 300000, v2.1.296 or later). Values above 64000 require v2.1.323 or later, so on their version they stop at 64000. Both variables want whole numbers in plain digits, and any other value counts as unset. Each also has cases in which it has no effect.

**Marketplace.** `CLAUDE_CODE_PLUGIN_GIT_TIMEOUT_MS` allows 120000 by default for a clone or refresh. They double it.

**Telemetry.** Pending spans get 5000 to flush (`CLAUDE_CODE_OTEL_FLUSH_TIMEOUT_MS`), and the exporter gets 2000 to finish at shutdown (`CLAUDE_CODE_OTEL_SHUTDOWN_TIMEOUT_MS`). They lengthen both. `CLAUDE_CODE_OTEL_HEADERS_HELPER_DEBOUNCE_MS` is an interval rather than a timeout: it sets how often dynamic OpenTelemetry headers refresh. They leave it at its default of 1740000, or 29 minutes.

```bash
export CLAUDE_CODE_OVERLOADED_RETRY_BASE_DELAY_MS="4000"
export CLAUDE_CODE_OVERLOADED_RETRY_MAX_DELAY_MS="64000"
export CLAUDE_CODE_PLUGIN_GIT_TIMEOUT_MS="240000"
export CLAUDE_CODE_OTEL_FLUSH_TIMEOUT_MS="10000"
export CLAUDE_CODE_OTEL_SHUTDOWN_TIMEOUT_MS="5000"
claude
```